**`advisor-tool-2026-03-01` and `advisor_20260301` are different strings**

`advisor-tool-2026-03-01` is the beta header of Claude's advisor tool, the feature through which an executor model consults a stronger advisor model. Requests must carry it while the tool is in beta. `advisor_20260301` is the tool type, which goes into an entry of the Messages API `tools` array together with the name `advisor`. Both refer to the same date, but the header separates its parts with hyphens, while the type joins the word to the date with an underscore and writes the date as eight unbroken digits.